Anthropic neither carries out the browser actions nor keeps page content beyond standard API handling when Claude works in a browser that your application runs. The work happens on the client side, through the browser use tool declared as `browser_toolset_20260801`. One condition limits the picture: Covered Models are subject to restrictions. With that exception noted, the tool is eligible for zero data retention, abbreviated ZDR.